Sofia, a security engineer at an energy cooperative, needs to delete and recreate Claude's link to a metering API. She would rather learn beforehand whether the link can return to the same group of channels than find out after it's gone.

Claude Tag has a way to check this before removing an authorization server. On the **Federated agent access** page, she clicks **Connect an AWS role** in **Cloud roles**. She isn't setting up AWS; that dialog simply offers the same access bundles as the authorization server dialog. She looks for the server's bundle in the **Access bundle** list and then clicks **Cancel**.

If the bundle is listed, she can choose it again, which keeps the `profile_id` in the server's tokens the same. If it isn't listed, or the dialog shows no list at all, the server has to go into another bundle.